How many other pages should an article point to? A freelance writer drafting a post on home composting for a garden supplier has a first draft with no links at all, and an earlier draft with a dozen.

Anthropic's marketing plugin, published in the knowledge-work-plugins GitHub repository, gives numbers in the on-page SEO checklist of its `content-creation` skill. The checklist recommends 2-3 internal links, meaning links to related content on the same site, and 1-2 external links, meaning links out to authoritative sources.

Applied to the composting post, the writer would choose two or three related pages on the garden supplier's own site and link to them. He would then add one or two links to outside sources that are authoritative on the subject. The two kinds have different tests: internal links should lead to related content, and external links should lead to authoritative sources.